Per-parameter buffering is how the Claude API treats tool input on a stream by default. The API emits no `input_json_delta` event (a fragment of the tool's JSON input) for a parameter until that entire parameter has been generated and validated. How noticeable this is depends on size. For the input below, the delay is invisible:

```json
{"location": "Paris"}
```

A parameter of 20K tokens, by contrast, leaves a silent gap of multiple minutes on the stream.